# A short glossary for OpenTelemetry traces under async tools

Claude Managed Agents is in beta and uses the beta header `managed-agents-2026-04-01`. OpenTelemetry spans are supported in sessions that have async tools. The entries below give the vocabulary for reading a trace from such a session.

**Span.** The unit of an OpenTelemetry trace: a timed record of one piece of work, which can have a parent and children.

**Turn span.** The span for one period in which the status is `running`. The name suggests one span per turn, but the boundary is the period of `running`, so a turn span may describe only part of a turn.

**Call span.** An informal name for the span of a call that the API runs. It has a fixed place in the tree: its parent is the turn span in which the call runs. To see which period of `running` a call ran in, look at its parent.

**Overlap.** Two pieces of work that share part of the same time range. The span of a call that the API runs can overlap model requests, so a timeline that shows a call in progress during a model request is valid. Adding the two durations together would count the shared time twice.

**Script.** With async tools, a script makes calls and produces output that the agent reads. The script has no span of its own, so searching a trace for one finds nothing.

**Call with no event.** A call for which the session has no event. Such a call has no span either, which means that the number of spans in a trace is not a complete count of the calls that were made.